Waiting on a reviewer, Siobhan flips to her browser every few minutes to check whether her branch has been approved, then flips back to Claude Code.

The Claude Code status line can carry that information. It is a bar at the bottom that shows a script's output, built from session JSON on stdin. `pr.number` and `pr.url` describe the open pull request for the current branch and mirror the PR badge in the footer. They are absent outside a git repository, until a pull request is found, and once it merges or closes. `pr.review_state` is `approved`, `pending`, `changes_requested` or `draft`, and it may be absent even when `pr` is present, so it needs a separate check.

```python
import json, sys
pr = json.load(sys.stdin).get("pr")
if pr:
    print(f'#{pr["number"]} {pr.get("review_state", "")} {pr["url"]}')
```